**Q: My handler for Claude Tag Bundle repository updates only sees "403". Where's the actual reason, and which values should I handle?**

Read `error.details.error_code` in the response body; that is where the Claude API's beta Update Bundle Repositories endpoint puts its specific codes. Five of them come with HTTP 403:

- `api_key_scope_missing`
- `claude_tag_writes_not_enabled`
- `compliance_configuration_restricted`
- `organization_level_scoped_api_key_required`
- `remote_sessions_not_enabled`

Keep a fallback branch as well, because this endpoint, like any method in the Claude API, can also return the general HTTP errors. Its 400 and 409 codes appear in the same `error_code` field.